Ten saved files supply the raw material for the calculations in an S&P Global earnings preview. The text files are `company-info.txt`, `transcript-extracts.txt` and `kensho-findings.txt`. The CSV files are `financials.csv`, `segments.csv`, `prices.csv`, `peer-eps.csv`, `peer-market-caps.csv`, `consensus-eps.csv` and `earnings-dates.csv`. All of them live in `/tmp/earnings-preview/`, and Claude must read every one back before computing margins, growth rates, valuation multiples or returns. That read-back opens Phase 6 of `earnings-preview-single`, a skill in S&P Global's partner-built plugin in Anthropic's financial-services repository.